# Troubleshooting: my MCP App doesn't show up

An MCP App is interactive UI that an MCP server renders inside a Claude conversation. These entries assume Claude's JavaScript quickstart server, registered in Claude Code as `quickstart`, running on `localhost` with a UI added to its `roll_dice` tool.

**Claude Code reports the rolls but draws no dice.** This is expected. After you add an MCP App, Claude Code keeps working with the server as a text-only client: `claude mcp list` shows `quickstart` connected, and a `claude -p` prompt still calls the tool. Claude Code never renders the UI. Rendering needs a host that supports MCP Apps, such as the Claude desktop app.

**The `stream-json` output shows JSON where my text message used to be.** The tool now returns `structuredContent`, the data object that the UI draws from. In that case the `tool_result` that Claude receives in Claude Code is the object serialized as a string, not the tool's `content` text:

```text
{"sides":20,"count":3,"rolls":[7,11,12],"total":30}
```

Nothing is broken, and the rolls are still reported.

**Adding `http://localhost:3000/mcp` by URL doesn't connect.** On claude.ai and in the Claude desktop app alike, a server added by URL is contacted from Anthropic's infrastructure over the internet. A `localhost` address can't be reached along that path, even when the desktop app runs on the same computer as the server. The server needs a public HTTPS URL or a tunnel. Add authentication before hosting it for other people, since as written anyone who reaches it can call its tools.

**I want to see an MCP App render without hosting anything.** Run one of the finished example servers from the MCP Apps SDK on your machine and connect it to Claude Desktop through the desktop app's configuration file.